A multiplayer agent's memory is shared, and it grows over time from every person who works with the agent. The Claude Academy course Building Effective Human-Agent Teams lists shared memory among the three key capabilities of such an agent, alongside its own identity and credentials and its shared context. A single-player agent, by comparison, knows what its one user knows.